To let an agent log in for someone without the model seeing, saving or repeating the password, Anthropic designed a route that goes around the model. Encryption happens on the person's own device, using a key made for one use that lives nowhere except Anthropic's secure cloud browser machine. Still sealed, the password reaches the browser, and the browser enters it on the website. This route is the sign-in form that Claude Duet presents inside the Claude app.